The transcript in a tabletop-game narrator app has grown to hundreds of turns. Its developer wants to shrink the history but still have Claude remember the reasoning behind the last few scenes. The app uses the Claude API with Claude Opus 5.6, a model with preserved thinking: editing an earlier message can invalidate the thinking after it, and the request then fails the prefix check and can get a 400 error.

On-demand compaction fits this goal. The API writes the summary itself and returns it as a compaction block, which lets the recent turns keep their thinking, provided the feature's conditions for kept thinking are met. The developer places that block at the very start of `messages` and deletes the messages it summarizes. A summary written by the app's own code would not do this, because the kept turns' thinking would become invalid.